`cc-plugin-easel` is a built-in Claude Code mod that gives Claude a tool for drawing charts. It can also produce a chart automatically for MCP results in a supported time-series format, such as a Prometheus range query result. It is on in sessions that meet its requirements, which include a claude.ai subscription, Claude Code v2.1.321 or later (v2.1.326 or later for Team and Enterprise), and macOS or Linux outside WSL. Disable it in `/plugin`, or turn off **Auto charts** in `/config` to stop only the automatic charts.